**Getting from a Confluence space key to the ID that v2 needs**

Someone who knows a Confluence Cloud space only by a key like `ENG` holds the kind of identifier that the v1 API used. For v2 that key has to be turned into a numeric ID, because v2 uses numeric-string IDs for spaces, as it does for pages and comments. Anthropic's confluence-api skill in the claude-tag-plugins repository names the lookup for this translation, which is a query on the key:

```
?keys=ENG
```